Putting a group's display name, such as "Sales", into an installation-setting URL of the Claude Enterprise Plugins API produces a `400`. A well-formed `rbac_group_` ID can fail too: when setting a preference, the answer is `404` unless the group is visible to the organization in `GET /v1/organizations/rbac_groups` (scope `read:rbac_groups`), the endpoint that supplies these IDs. Apart from a group ID, only the word `organization` is accepted. The segment in question is `{target}` in `/v1/organizations/plugins/{plugin_id}/installation_settings/{target}`.